A deprecation SEP is the Specification Enhancement Proposal required to deprecate a Model Context Protocol (MCP) feature. It must identify the feature by name and link to its definition in `schema.ts` (where applicable) and in the specification prose. It must also state the rationale against the deprecation criteria, document the migration path or say explicitly that none is required, and specify the minimum deprecation window. SEP-2577 is a worked example.